**Decision guide: does Anthropic's financial services agent guide fit your project?**

The claude.com site carries a resource titled "The Financial Services Guide to Building Autonomous AI Agents." Four checks show whether a project matches what the guide says it covers.

1. **Is the organization a financial institution?** The guide is written for that sector, and its introduction speaks directly to the reader about the standards "your financial institution requires."

2. **Is the project leaving the experimental stage?** The guide is aimed at institutions that want to go from AI experiments to production-scale deployments. It frames those deployments as ones that meet the institution's compliance, security and performance standards.

3. **Is the goal an AI agent built on Claude?** The stated aim is to show how to build secure, scalable AI agents using Claude. In the guide's description, Claude is Anthropic's family of state-of-the-art foundational models, designed for safety and reliability.

4. **Is Amazon Bedrock the deployment path?** The approach that the guide promises to demonstrate has Claude deployed through Amazon Bedrock's fully managed generative AI infrastructure.

A team at a financial institution that has trialed AI and now wants to run Claude-based agents in production through Amazon Bedrock answers yes to all four checks. The listed reading time for the guide is 33 minutes.